Marking one session incomplete is the right outcome when a Claude Compliance API export cannot read a local session transcript page even oldest first. The pages already fetched stay, the export proceeds to its remaining work, and the failed request is not sent again. The failing response's `request-id` header goes to your Anthropic representative. This handling belongs to a 400 from `GET /v1/compliance/apps/sessions/local/{session_id}/messages` with error code `transcript_page_read_limit_exceeded`.